**For a runbook: under what conditions can Anthropic's `external_key` webhooks simply not show up?**

These cases apply to customer-managed encryption key events in organization webhooks (beta on the Claude API):

- No request uses the key: you might miss `external_key.failed`, since Anthropic sees a refusal only when a request uses the key.
- No request uses it within about a day of the last refusal: you might miss `external_key.recovered`, as Anthropic stops waiting for a success.
- Your key management service (KMS) has an outage or times out: both events, because an outage isn't a refusal.
- Keys at several organizations start failing at about the same time: both events and the emails, as the cause might be Anthropic or a cloud provider.
- The default workspace's key fails and encrypts your endpoint's name, description, or signing secret: every event until it works again.